**Users and Administrators in the PointOne Connector for Claude: A Comparison**

PointOne is a timekeeping and billing-compliance platform for law firms, and its connector lets Claude act in the signed-in person's PointOne workspace. The Claude marketplace listing for the connector describes abilities for users in general and one further ability for authorized administrators.

| Question | Users | Authorized administrators |
|---|---|---|
| What scope does the listing name? | Their own time entries | The whole firm |
| What can they do at that scope? | Create, update, and archive entries | Request firm-wide summaries |
| What condition is attached? | The entries are the user's own | The administrator is authorized |

Users have two abilities beyond those in the table. One is starting and stopping timers. The other is submitting entries for billing, which covers eligible entries and takes place after confirmation.

The contrast lies in both reach and kind. The entry-editing abilities are tied to a person's own records, and they alter those records. The ability that the listing gives to administrators extends across the firm, and it consists of asking for summaries.

One rule covers both roles. Every action taken through the connector stays subject to the user's permissions, firm settings, ownership restrictions, and ethical walls, which are internal barriers that screen certain people from certain clients or matters. Because that rule applies to all actions, an administrator's request for a firm-wide summary falls under it in the same way as a user's edit to a time entry.